**We have about forty Agent Skills across teams and nobody knows who owns what. What should we be tracking?**

Keep an internal registry with one entry per Skill, and adopt consistent naming conventions across the organization. Each entry for an Agent Skill (a directory holding `SKILL.md` and any bundled files that Claude uses for a workflow) should record five things:

- **Purpose:** the workflow the Skill supports.
- **Owner:** the team or individual responsible for maintaining it.
- **Version:** the one currently deployed.
- **Dependencies:** any MCP servers, packages, or external services it requires.
- **Evaluation status:** the date of the last evaluation and its results.

The owner field answers your immediate problem. The evaluation field shows which Skills have gone a long time without a rerun.